**Memberless requests in a role-limited setup**

*Surely automated traffic is always inspected, since role limits are about people?*

Not with **Only selected roles**. In Inference hooks for Claude Enterprise, that **Inspect** setting checks only members who are set to **Custom roles** and assigned one of the roles you selected. A request with no member behind it has no role to match, so it isn't inspected and your AI security server, which returns the allow or deny verdicts, doesn't see it. Requests made with API keys fall into this group, and so do Claude Tag conversations in Slack. Account for that gap when judging results from a role-limited trial.